**Java developer, fairly new to Claude Managed Agents. The JSON examples have a `configs` list for changing a single tool. What do I call in Java to add an item to it?**

Call `.addConfig(...)` and pass it the config type made for that specific tool. `configs` holds the per-tool overrides of the agent toolset (`agent_toolset_20260401`), and the Java SDK treats it as a union with one member per built-in tool. For `web_fetch`, the call takes this shape, where the dots stand for the settings you apply:

```java
.addConfig(BetaManagedAgentsWebFetchToolConfigParams.builder()...build())
```

Each of the eight tools has a type of its own, such as `BetaManagedAgentsBashToolConfigParams` for `bash` and `BetaManagedAgentsWebSearchToolConfigParams` for `web_search`. Java code from an SDK version with one shared config type must be updated to construct entries this way.